A developer at a ticket-resale company sees requests to the Claude API start failing minutes after a big concert goes on sale. He checks his organization's allowances and finds usage comfortably below them, yet the responses say 429.

The explanation can be a ramp limit. According to Anthropic's changelog entry "Claude API adds ramp limits," ramp limits cap how fast an organization's token usage on a model can grow, and they are separate from rate limits. Because the two are separate, a request made after a sharp jump in traffic can return a 429 rate_limit_error even while the organization is under its rate limits.

Headroom under his rate limits therefore doesn't rule out the error, and the sudden surge from the ticket sale is the thing to examine. Anthropic described ramp limits as rolling out to Claude API organizations.